**Q: How do I disable the text codes on my Claude account? Will it log me out?**

Turning off two-step verification leaves you signed in. Go to claude.ai in a web browser and open Settings > Account. In the Two-step verification section, click "Turn off" beside Turn off two-step verification, then click "Turn off" again in the dialog that appears to confirm. You'll see "Two-step verification is off." The change is only allowed shortly after you sign in, so Claude may ask you to sign in again first. That sign-in needs a texted code, so don't log out if you can't receive texts at your number.